**I'm threat-modeling a Claude Managed Agents deployment. I assumed only our system prompt steers the agent. Can a mounted GitHub repo steer it too?**

Yes. When a cloud sandbox session in Managed Agents (beta) starts with a repository mounted, the skills in its root `.claude/skills/` directory load as agent instructions, and nothing reviews them. Content there can be added or edited through a merged external PR, a compromised dependency, or any contributor with commit access. Injected text is more than a nuisance, because session tools such as `bash` (shell commands) and `web_fetch` (fetching a URL) give it real capability to act. Count that directory as part of your trust boundary, mount only trusted repositories, and audit `.claude/skills/` before mounting one that has external contributors.